**Three read endpoints for Claude Enterprise custom roles, compared**

The Admin API gives a Claude Enterprise (claude.ai) organization three ways to look at its custom roles, and all three are `GET` requests. None of them creates, edits or deletes a role. A custom role comes into being in claude.ai organization settings, or Anthropic provisions it, and the API reports what exists.

| Question | Endpoint |
| --- | --- |
| Which custom roles do we have? | `GET /v1/organizations/rbac_roles` |
| What is the role with this ID? | `GET /v1/organizations/rbac_roles/{rbac_role_id}` |
| What does this role grant? | `GET /v1/organizations/rbac_roles/{rbac_role_id}/permissions` |

The scope for each is `read:members`, on an Enterprise Admin API key. An organization-level key is enough, and the catalog that comes back belongs to that organization.

The Python SDK has one method per endpoint:

```python
client = anthropic.Anthropic()
role_id = "rbac_role_01CdEfGhIjKlMnOpQrStUv"

for role in client.beta.organization.rbac_roles.list(limit=20):
    print(f"{role.id}: {role.display_name}")

role = client.beta.organization.rbac_roles.retrieve(role_id)
print(f"display_name: {role.display_name}")

permissions = client.beta.organization.rbac_roles.permissions.list(role_id, limit=20)
for permission in permissions:
    print(permission.action)
```

The list endpoint returns `rbac_role` objects carrying `id`, `display_name`, `created_at` and `updated_at`. It suits discovery, when no ID is known yet. The single-role endpoint suits a job that already holds an ID.

The permissions endpoint has a paging quirk. It leaves out rows for features that are not enabled for the organization, so a request with `limit=20` can return a page of fewer than 20 rows even though `has_more` is `true`. Code that pages by hand should decide whether it is finished from `has_more`, never from the row count.